The Claude Code champion kit, a Claude Help Center guide for engineers who promote Claude Code on their teams, identifies not knowing where to start as the most common reason adoption stalls. Documentation can describe what is possible, but it takes something else to move people from curiosity to a first attempt: an example from a trusted colleague, drawn from the same codebase, the same workflows and the same constraints. A champion removes the obstacle by making their own experience visible.